Nadia builds a C# tool that extracts recipe data from Claude's replies. Several parts of her code ask for the typed result of the same reply, and she has been passing a local variable around for fear that the text is parsed again each time.

Version 13.17.0 of the Anthropic C# SDK, released on 2026-12-03, made the structured output helper `Parsed()` parse the structured output text once. That release also sped up deserialization of large responses and used less memory and time to build requests, so upgrading to 13.17.0 or later is the step to take.

Two API additions came with it. One was the analytics list of projects in the new projects experience, which was in beta. The other was the `organization_url_fetch_disabled` error code, which Nadia's error handling can check for by name.